Claude Opus support for structured outputs spans seven versions. Structured outputs are the Claude API features that hold a response (`output_config.format`) or a tool's inputs (`strict: true`) to a JSON schema. They work on Claude Opus 5.6, Claude Opus 5.5, Claude Opus 5 and Claude Opus 4.8, and the earlier Claude Opus 4.7, Claude Opus 4.6 and Claude Opus 4.5 support them as well.